**Q: So I'm trying to get Claude Science working on our group's server, but I can't select Add compute. We use customer-managed encryption keys, if that matters. Am I stuck?**

There's another route if your organization has **Chat and Cowork unified** on and isn't a HIPAA organization. In an organization with customer-managed encryption keys (CMEK), members who can't select **Add compute** can open the **Code** tab in the Claude desktop app, add an SSH connection, and start a session on it. After that, start a new chat and ask Claude to use that machine over SSH.

An Owner needs **Members' computers**, **SSH**, and Claude Code's **Desktop** setting on. Send your messages from the desktop app on your computer, because code doesn't run on that machine from the web or a phone.